A grant writer for a community theatre has a cover letter, a budget and a narrative in three separate files, but the funder accepts a single upload. Anthropic's `pdf` skill, part of the anthropics/skills repository, merges PDFs with the Python library pypdf.

```python
from pypdf import PdfWriter, PdfReader

writer = PdfWriter()
for pdf_file in ["doc1.pdf", "doc2.pdf", "doc3.pdf"]:
    reader = PdfReader(pdf_file)
    for page in reader.pages:
        writer.add_page(page)

with open("merged.pdf", "wb") as output:
    writer.write(output)
```

Only one `PdfWriter()` is created, before the loop, so that all pages collect in the same place. Each input gets its own `PdfReader`, and every page it holds is passed to `writer.add_page(page)`. The last step opens the destination in `"wb"` mode and saves it with `writer.write(output)`. The grant writer replaces the three file names with her own.